The numbers don't add up for Hana, an accountant at a software firm on Claude Enterprise. She summed every employee's Claude cost for the month, and the total falls short of what the organization spent overall.

Her figures came from the legacy `GET /v1/organizations/analytics/user_cost_report` endpoint, which includes only cost attributed to a user account. Spending with no user account behind it is left out. Two examples are Code Review usage and Claude Tag (Claude in Slack) usage in Slack channels.

For the full picture by product, Hana should call the cost report and group it by product:

```
GET /v1/organizations/analytics/cost_report?group_by[]=product
```

That request, shown here without its date range, reports all cost by product. The per-user report, which needs an API key with the `read:analytics` scope, remains suited to ranking individual people, but its sum is not the organization's whole bill.